# Product requirements: a research report generator that returns text and charts

**Purpose.** The service reads a large set of papers, writes a report, and draws charts with the code execution tool, which lets Claude run code and produce files. The client is written in Java.

**Model.** The service uses Claude Fable 5.1 (`claude-fable-5-1`), launched on September 1, 2026 as the successor to Claude Fable 5 for long-running agentic coding, knowledge work, and research. It arrived with a 1M token context window by default, 128k max output tokens, and always-on adaptive thinking, specifications it shares with Claude Mythos 5.1. Like Claude Fable 5, it requires 30-day data retention and is unavailable under zero data retention unless Anthropic expressly authorizes it.

**Platform.** The model launched on the Claude API, Claude in Amazon Bedrock, Claude Platform on AWS, Claude Models on Google Cloud (Google managed), and Claude in Microsoft Foundry. This service runs on the Claude API.

**Marking of output.** Report text generated by Claude Fable 5.1 carries Anthropic's text watermark, as does text from Claude Mythos 5.1. Supported image, video, and audio files produced through the code execution tool carry C2PA Content Credentials when retrieved through the Files API on the Claude API. Neither kind of marking calls for changes to requests or response handling, so no work is scheduled for it.

**File retrieval.** The client pins Java SDK 2.59.0, released on August 27, 2026. In that version `client.beta.files` stopped sending the `files-api-2025-04-14` beta header and began returning the same shapes as `client.files`. The client must not add the header itself, because requests that still send it keep receiving the beta shapes.